A developer of a server maintenance agent lets Claude run shell commands through the bash tool. A backup command takes a while, so she replies "still going" and plans to send the output afterwards. The Messages API answers with a 400 error containing `only when the call's tool is a custom tool that the request defines`.

Her interim reply was a `tool_result` with `status: "running"`, part of async tools. A result can set that status, or follow an earlier result of the same call, only when the call's tool is a custom tool defined in the request. The bash tool isn't a custom tool, and neither is the wait tool, so their calls can't be async.

She fixes the conversation by replacing that call's results in `messages` with one final result. As for any tool call, she sends it once the backup command has finished.